Yusuf, a platform engineer, has been assembling raw HTTP requests to `/v1/environments` inside a Rust provisioning service, and he is tired of keeping the paths straight by hand.

The Anthropic Rust SDK wraps them in the beta resource `client.beta().environments()`. Four methods return a `BetaEnvironment` when awaited: `create(EnvironmentCreateParams)` sends `POST /v1/environments`, `retrieve(EnvironmentRetrieveParams)` sends `GET /v1/environments/{environment_id}`, `update(EnvironmentUpdateParams)` sends `POST /v1/environments/{environment_id}`, and `archive(EnvironmentArchiveParams)` sends `POST /v1/environments/{environment_id}/archive`. For an inventory, `list(EnvironmentListParams)` sends `GET /v1/environments` and returns `Page<BetaEnvironment>`. Removal is `delete(EnvironmentDeleteParams)`, which sends `DELETE /v1/environments/{environment_id}` and returns `BetaEnvironmentDeleteResponse`. Archiving and deleting are therefore separate methods with different return types, and Yusuf's service needs a separate code path for each result.